**I administer our Claude organization and want a weekly script that reports on our API keys. If its output lands in a log, would the actual keys be in there?**

No, the full secrets never appear. Organization admins can automate key management with Admin API endpoints such as List API Keys and Retrieve API Key, and for each key these return only a partly hidden hint of the secret. A report can also use each key's `status`: a disabled key shows `"inactive"`, a re-enabled key shows `"active"`, and a deleted key stays in List API Keys as `"archived"`. One detail for the script: leave the `anthropic-workspace-id` header out of Admin API requests, because the Admin API refuses it.